**Questions teams ask about Claude Code 2.1.280**

These answers describe the Claude Code 2.1.280 release, dated September 22, 2026.

*Does a renamed key file get uploaded by `/ultrareview`?*
The release improved `/ultrareview` uploads so that renamed copies of key files also stay on your machine. Two examples of such names are `id_rsa copy` and `kubeconfig (1).yaml`.

*How can we tell whether Code Review used all of REVIEW.md?*
Read the Code Review check run. It was improved to report when REVIEW.md instructions were cut, or left out of the review, because they exceeded a size limit. The report gives the file's name and the limit.

*What happens to a plugin marketplace named to resemble a reserved one?*
Claude Code began refusing it at the moment someone tries to add it. If a marketplace whose name imitates a reserved marketplace name had been added earlier, it stopped loading.

*Can someone interrupt Claude in a Slack thread?*
Yes. Claude Tag, through which Claude works in Slack, added Slack's native Stop button to Claude's threads in channels, and Stop interrupts the task. Those threads also gained a thread title and the native Working indicator, which remains visible until Claude finishes.

*Why did a notice about guests appear in our Slack channel?*
Claude Tag added a short channel notice for use under a Restrict or Channel only guest setting. It appears when a guest joining, or the last guest leaving, changes how Claude responds in that channel.